Halfway through a long refactor, with Claude Code still editing files, Diego notices a function he does not understand. His usual workaround is to stop the task, ask, and then tell Claude to carry on, or to open a fresh chat that knows nothing about the work.

Claude Code's built-in `/btw` command covers this case. It asks a quick side question while Claude is actively working, without interrupting it:

```
> /btw what does the retry logic do?
```

The question has the full context of the conversation, so Diego does not have to explain the refactor again. Two limits apply. A `/btw` question is single-turn, meaning one question and one answer, and it makes no tool calls. It suits a quick question about the ongoing work, not a request that needs Claude to use tools.